**Q: Some quotes in my /claim-chart export start with an apostrophe. That's deliberate protection against spreadsheet formulas, isn't it?**

Yes. To prevent formula injection, where text in a cell gets executed as a formula, the /claim-chart skill in the litigation-legal plugin (Anthropic's claude-for-legal repository) tells Claude to check every cell written to CSV, XLSX or Sheets. If a value begins with `=`, `+`, `-`, `@`, `\t` (tab) or `\r` (carriage return), it is prefixed with an apostrophe (`'`). The default is neutralize-then-write. The skill explains that verbatim evidence from adversarial material can contain strings such as `=HYPERLINK(...)` that a spreadsheet would run, and that RFC 4180 quoting alone does not defeat this. It also has Claude log the neutralized cells for the reviewer.